**`stop_reason` in the Anthropic Python SDK**

`stop_reason` is an attribute of the message object that `client.messages.create(...)` returns in the Anthropic Python SDK. It holds the reason Claude stopped sampling, meaning why it stopped generating output. Printing the attribute shows that reason. One possible value is `max_tokens`, which appears when the request's output limit was reached.

```python
import anthropic

client = anthropic.Anthropic()  # reads ANTHROPIC_API_KEY from the environment
message = client.messages.create(
    model="claude-haiku-4-5",  # legacy Claude Haiku 4.5
    max_tokens=4096,
    messages=[{"role": "user", "content": "Please write five stories."}],
)
print(message.stop_reason)
```